**Could someone give me a working terminal command to list a Plugin's installation settings? I'm unsure where the key goes.**

The key travels as a Bearer token in the `Authorization` header. This curl command calls the Plugins API, which serves Claude Enterprise organizations only (not those with HIPAA readiness enabled):

```bash
curl https://api.anthropic.com/v1/organizations/plugins/$PLUGIN_ID/installation_settings \
    -H 'anthropic-version: 2026-10-21' \
    -H "Authorization: Bearer $ANTHROPIC_API_KEY"
```

Set `PLUGIN_ID` to the `plugin_`-prefixed ID of an organization-owned Plugin. Set `ANTHROPIC_API_KEY` to an Admin API key with the `read:plugins` or `read:org_audit` scope, or to a Compliance Access Key with `read:compliance_org_data`, a scope accepted only while the Compliance API is enabled.